Before a two-day hackathon, an engineering manager is writing a checklist so that nobody loses the first morning to setup. Her developers will use Claude Code with Amazon Bedrock, and one of them asked whether everyone has to install the AWS command-line tool.

Three items are required. The team needs an AWS account that has Amazon Bedrock access enabled. It needs access, inside Amazon Bedrock, to the Claude models it wants to use, for example Claude Sonnet 4.6. It also needs appropriate permissions in IAM, the AWS system that controls what an identity may do.

The AWS CLI is optional. A developer has to install and configure it only when no other mechanism for getting credentials is available. The manager lists the account, the model access and the IAM permissions as mandatory, and marks the AWS CLI as needed only by people who lack another route to credentials.